**An unrelated edit quietly resets a toolset setting**

On Monday a developer removes a nested toolset key from a Claude Managed Agents agent file, and the sync reports no change, so the previous value may still be active. On Friday a system prompt edit is applied, and the missing key can fall back to its default with no mention in the plan. Both effects come from deleting a key such as `permission_policy` in a file handled by `ant apply` (Anthropic CLI 2.18.0 or later). Write the full desired value to prevent them.